**AI governance (category 8)**

AI governance is the last category of the launch review framework in Anthropic's product-legal plugin. It poses four questions: whether the launch uses AI in any form, whether the use case is in the registry, whether an AI impact assessment is done, and whether vendor AI terms have been reviewed. Its scope includes third-party models, internally built models, AI-powered vendor features, automated scoring or classification, generative content, recommendations and predictions. The framework notes that AI-specific rules are evolving and vary substantially by region and sector. When no AI component is detected, the category is auto-skipped.